# Decision guide: which DELETE to send in the Zoom Accounts API

Several Zoom Accounts API operations use the `DELETE` method, and they do different things. This guide covers four of them, as listed in the Accounts reference of the Zoom plugin's rest-api skill in Anthropic's knowledge-work-plugins repository. Each call is named by its operation ID, the label for one method on one path.

**If a member should stop holding a role,** unassign it with `DELETE /roles/{roleId}/members/{memberId}` (`roleMemberDelete`). The shorter path `/roles/{roleId}/members` handles the rest of role membership: `GET` lists the members in the role (`roleMembers`) and `POST` assigns the role (`AddRoleMembers`).

**If the role itself should go,** call `DELETE /roles/{roleId}` (`deleteRole`). When the role only needs changing, `PATCH` on that path updates role information (`updateRole`), and `GET` there returns role information (`getRoleInformation`).

**If an Information Barrier policy should be removed,** call `DELETE /information_barriers/policies/{policyId}` (`InformationBarriersDelete`). The alternatives on this path are `PATCH`, which updates the policy (`InformationBarriersUpdate`), and `GET`, which retrieves it by ID (`InformationBarriersGet`).

**If a data deletion request should be called off,** call `DELETE /data_requests/requests/{requestId}` (`CancelDataRequest`). Here the method cancels the deletion request. A `GET` on the identical path does a separate job, listing the downloadable files for an export data request (`GetDownloadableFilesforDataRequest`).

The two role calls are the closest pair, since both begin with `/roles/{roleId}`:

```
DELETE /roles/{roleId}
DELETE /roles/{roleId}/members/{memberId}
```

The first line deletes a role, and the second, with its member ID, unassigns a role.